**Worked example: one revenue figure and one meeting slot**

Consider a coffee roaster in Portland whose owner uses Anthropic's Small Business plugin. A command passes quarterly revenue from one skill to a growth skill, and later Claude is asked to find a meeting time. The plugin's guide `small-business/shared/chain-seams.md`, which deals with seams (the joins between skills in a chain), governs both moments.

*The revenue handoff.* For Q2 2026, the guide's figures show USD 971,794 in the QuickBooks P&L for the whole company and USD 23,653 in Shopify for the online store. Claude is told to ask, ahead of the handoff, what the value measured and whether the receiving skill measures the same thing. Here it does not, since the ads could reach only online revenue. The company total may still cross as labelled context, but it stays out of the arithmetic. Used in the calculation, it would turn a real 4.7× return into 194×. This is the shape that the guide finds common to its seam defects: a figure true in one skill's world gets read as true in another's. The guide treats it as the error of `absent-is-not-zero.md` one level up, that error being a gap in the data taken for a fact about the business.

*The meeting slot.* A suggestion tool names an open day. That answer alone is never grounds for proposing or booking. Claude first fixes the hour using the timestamp's offset, because checking availability adds to the guide's time-zone rule and does not replace it. Next it reads the day's actual events and confirms the window is clear. The owner is shown the time only after both checks.